An opaque number with no stable prefix identifies a Google service account inside the Google-signed identity tokens that workloads exchange for Claude API access tokens under Workload Identity Federation. That number is the account's unique ID, and Google never reuses it. The readable address, such as `inference-worker@my-project.iam.gserviceaccount.com`, travels in a different claim, `email`. The claim that carries the numeric unique ID is `sub`.